**Where a Zoom webhook carries its signature and timestamp**

Confirming that a webhook request came from Zoom depends on two values that travel in the request headers: a signature and a timestamp. The partner-built Zoom plugin for Claude, found in the anthropics/knowledge-work-plugins GitHub repository, lists the header for each. The request timestamp is sent in `x-zm-request-timestamp`, read in the plugin's Node.js example as `req.headers['x-zm-request-timestamp']`. The request signature is sent in `x-zm-signature`, read as `req.headers['x-zm-signature']`.